**Runbook: moving a Claude Tag Bundle from one Slack channel to another**

Use this procedure when a team changes channels and its Claude Tag Bundle has to follow. It relies on the Claude Tag API (beta, header `experimental-claude-tag-2026-10-21`, Claude Enterprise organizations only). Each attachment of a Bundle to a Slack channel or Slack workspace is recorded as a Bundle target.

1. **Rule out on-call cases first.** Attach and detach requests both return `400` when the Bundle is the on-call Bundle, and also when an on-call setup manages the channel or workspace. Check the Bundle, the old channel, and the new channel before you continue.
2. **Attach the Bundle to the new channel.** If you aren't sure that the request went through, send it again. A Bundle can be attached to a channel or workspace only once, so the repeat answers `200` and hands back the Bundle target that already exists.
3. **Record the new target ID.** Treat it as an opaque value. It's never the Slack channel's own ID.
4. **Detach the Bundle from the old channel.** This request behaves differently on a repeat: detaching a second time returns `404`.
5. **Handle channel settings separately.** Attaching and detaching leave the settings of the channel or workspace as they were, so this procedure neither moves nor clears them.

**Rolling back.** Attach the Bundle to the old channel again. The target comes back under the ID that it had before, because the same Bundle and channel always share one target ID. References that you saved earlier need no edit.